**Case study: stopping a catalog cleanup midway**

A retailer runs an agent on Claude Managed Agents (beta, Claude API) to tidy product listings. Three features cooperate in the design.

The agent's knowledge of the retailer's naming conventions comes from a skill. Skills are reusable, filesystem-based expertise that you attach to an agent for a domain-specific workflow, and catalog cleanup is one such workflow.

Changes reach the catalog through a custom tool, `rename_listing`, which the retailer's application executes. The tool has the `auto` permission policy, so each call comes with an `evaluated_permission` of `allow`, `ask` or `deny`.

A merchandiser supervises through a dashboard built on the session event stream. With the stream, the application sends events to the session, streams the responses, and can interrupt or redirect the work in progress.

Partway through, the merchandiser notices that the wrong product category was requested. At that moment the application holds a `rename_listing` call marked `allow` that it has not yet started. The merchandiser interrupts the session, and that call closes.

The application's worker reaches the call a moment later. Its permission value is `allow`, but a call that closed before it was run is to be skipped, so the listing keeps its name. Had the worker looked only at the permission value, it would have made a change after the merchandiser stopped the work.

The merchandiser then redirects the session to the intended category, and the application checks each new call before running it.